"The thinking lever" is a session from Code w/ Claude 2026, an event run by Anthropic. Its subject matter is thinking budgets, effort levels, and the tradeoffs in cost, latency, and quality that come with them. The session has its own page on claude.com, at claude.com/code-with-claude/session/ldn-the-thinking-lever, and that page offers a recording through a "Watch recording" link.